**Decision guide: where Claude can do hands-on work in a Claude Enterprise CMEK organization**

A customer-managed encryption key (CMEK) encrypts covered Claude Enterprise data with the organization's own key, and it changes which surfaces are available. Choose by task.

**The task needs a member's browser.** Use Claude in Chrome, which your key covers. Its setting is reached from the Claude in Chrome item under **Organization settings** in claude.ai.

**The task needs a member's computer from a web or mobile chat, or from a cloud run of a scheduled task.** That depends on the Computer access setting, which is off under CMEK and can't be turned on. Chats in Claude Desktop on that same computer aren't governed by this setting.

**The task is desktop, office or research work.** Cowork in Claude Desktop, Office agents including Claude for Outlook, and Claude Science (beta) are all encrypted with your key.

**The task recurs.** Scheduled tasks in the unified Claude experience, which joins chat and Cowork, are covered: the name, the instructions and the content of each run. If you monitor activity through OpenTelemetry, note that export from Cowork sessions in the cloud is off, and this includes cloud runs of scheduled tasks and the cloud portion of a chat.

**The task is coding.** Claude Code on the CLI is covered, with its message content. Claude Code Desktop is an option for local sessions once an owner turns it on from the Claude Code page under **Organization settings**; its default is off. Claude Code on the web and Code Review are unavailable.